Zero and 3,601 are both refused as the lifetime of the JSON Web Token (JWT) that Claude Tag signs for an `oauth2_jwt_bearer` credential. Each falls just outside the accepted range of 1 to 3,600 seconds, so the Claude Tag API answers with `400` and gives no error code. The field that holds this value is `jwt_lifetime_seconds`, and it defaults to 300 when omitted. The API is a beta feature for Claude Enterprise organizations only.